Before approving new software, Tom, who keeps the books for a roofing company, asks one question: how many separate subscriptions will this turn into? The sales team wants help with its GoHighLevel automations now and may want other add-ons from the same maker later.

The listing for Workflow Builder for GoHighLevel, a plugin in the Claude marketplace, gives him this answer: "One MakeBox plan covers all the tools and all MakeBox plugins for GoHighLevel." MakeBox supplies the tools behind the plugin, reached through the Makebox Ghl connector at mcp.makebox.ai. By the listing's account, those tools amount to more than 700 actions across contacts, conversations, calendars, deals, invoices, emails, social posts, AI agents and more. If the team later adds another MakeBox plugin for GoHighLevel, the listing says the same plan covers it.